**The ending notice of a workflow run**

In Claude Managed Agents (beta), the ending notice is what the server sends the agent after a dynamic workflow run emits `workflow_run.status_ended`. The agent takes a turn on it. The notice is not an event on any stream, while the events of the agent's turn are visible as usual. A run that ends because the session was archived or terminated is the exception: it gets no notice and no turn, and `session.status_terminated` follows instead.